**Org developer here. I want a personal Claude key limited to our analytics workspace, but I'm not a member of it. Possible? The default workspace let me make one without any membership.**

Not for analytics as things stand. An organization developer can create a personal Developer API key scoped to one workspace when they are a member of that workspace, so you need to be added first.

The default workspace behaves differently because it has no member list. Organization developers and admins can create both personal keys and legacy workspace keys there.

Your role also lets you create a personal key scoped to the organization. That key works only in workspaces where your role allows API use, and each Claude API request made with it has to name a workspace.